# Bug ticket: stall detector cancels healthy Claude streams

**Component.** A watchdog in our agent service, which reads raw Messages API server-sent events from `claude-opus-5-6` with tools and thinking in use. It cancels any request that shows no visible text for a while.

**Symptom.** Requests are cancelled although no `error` event was received.

**Finding 1: thinking text is absent by design.** The thinking display setting controls what text `thinking_delta` events carry. Its default on Claude 4.7 and later models, and on Claude Mythos Preview, is `"omitted"`, which means no text. We never changed it. With `"omitted"` (and with the beta value `"updates"`), a block that holds reasoning still produces at least one `thinking_delta` whose `thinking` is an empty string, and then the signature. The watchdog counted those deltas as silence.

**Finding 2: `"summarized"` is not a full fix.** That value returns a summary of Claude's reasoning, but depending on the model the summary either streams while Claude thinks or shows up after the reasoning is over. A block with text may also begin with empty deltas.

**Finding 3: tool arguments come in bursts.** The API's default is to buffer each key and value of a tool's `input` until complete, and only then to emit it as several `content_block_delta` events of chunked partial JSON. A long argument can mean a delay between events while the model writes it.

**Finding 4: pings can't serve as a clock.** An event such as `event: ping` with `data: {"type": "ping"}` may occur any number of times and at any point, including right after `content_block_start`. We cannot count on a particular number of them.

**Resolution.** The watchdog no longer treats missing text as proof of a stalled request.